"Are we getting old-style or new-style sign-in tokens?" asks the developer of a landscaping quote writer, who has been guessing from the age of the company's Azure tenant. The token itself answers the question. In Workload Identity Federation, an Azure workload presents a Microsoft Entra token to Anthropic and receives a Claude API access token in return, and the Entra token states its version in the `ver` claim.

The developer decodes a sample token and reads `ver`. A value of `1.0` appears when the audience app registration, the Entra app that represents the Claude API, leaves `requestedAccessTokenVersion` unset, which can happen when an existing registration is reused. A registration configured with `api.requestedAccessTokenVersion: 2` yields v2.0 tokens.

The result matters because the issuer URL, the wizard's **Token issuer** selection, the `aud` value and the claim holding the caller's client ID all differ between versions.